A wedding planning app wants its agent to check venue availability through an MCP server that a freelancer runs. Nobody on the team knows how the freelancer's code treats credentials. The agent runs on self-hosted Claude Managed Agents, and the plan is for the server to fetch its OAuth tokens.

Those tokens would come from workload authorization grants (WAG, in beta): the server signs a short-lived grant for the agent and trades it at the authorization server. The MCP server then receives the access token, and it can use that token or pass it on. It can also write the token into a tool result, and a tool result joins the session history.

For this reason, list only MCP servers whose operator you trust. The team should settle whether it trusts the freelancer before adding that server's URL to the settings file.